Sandbox auto-allow in Claude Code was improved in version 2.1.292. The condition is that strict sandbox mode is set in user, managed or `--settings` settings. When it is, an interpreter command that begins with an environment variable prefix runs unprompted. Anthropic's changelog gives this example:

```bash
FOO=bar python3 app.py
```